**The three security tiers of Launch Radar compared**

Launch Radar, a Claude Managed Agent template in anthropics/claude-for-legal that triages upcoming product launches for legal review, treats tracker tickets as untrusted input. A product manager can put arbitrary text in a title, description or comment, and an attacker can file a ticket. The triage routes on a ticket's content and does not vouch for the ticket. The template separates its work into three tiers.

| Tier | Touches untrusted tracker content? | Tools | Connectors |
|---|---|---|---|
| `tracker-reader` | Yes | `Read`, `Grep` only | Linear, Jira (atlassian), Asana, all read-only |
| `risk-classifier` / orchestrator | No | `Read`, `Grep`, `Glob`, `Agent` | Orchestrator only: Linear, Jira, Asana, Drive, all read-only |
| `memo-writer` | No | `Read`, `Write`, `Edit` | None |

`tracker-reader` is the one tier exposed to ticket content. It hands on a JSON list of launches that is length-capped and schema-validated.

The two members of the middle tier differ in access. `risk-classifier` has no MCP and no network, and works from the validated list together with the user's calibration file. The orchestrator has read-only connectors, but it holds no Write tool and never parses raw ticket bodies itself.

Write access belongs to `memo-writer` and to no other worker. It produces `./out/launch-radar-<date>.md` and prepends the work-product privilege header from the plugin config. The README says to confirm the exact marking with the general counsel (GC) before deploying, since per-jurisdiction variations apply.